**Glossary for PDF work with the Claude API**

**Document block.** The item in a user message's `content` list that carries the PDF. In a Message Batches request with an inline PDF, its `source` object has three fields: `"type": "base64"`, `"media_type": "application/pdf"` and `data`, which holds the encoded file.

**Text block.** The item that states the prompt, such as `{"type": "text", "text": "Extract 5 key insights from this document."}`. It goes after the document block.

**Message Batches API.** The route for high-volume PDF processing with Claude. One request can cover many PDFs.

**Asynchronous processing.** How batches run. Answers do not come back with the creation call; the application checks on progress and collects results once processing has ended.

**`custom_id`.** The label on each batch entry, for instance `my-first-request` or `my-second-request`. Several entries may contain identical PDF data with different prompts, one posing a specific question and another requesting key insights, and each gets its own `custom_id`.

**Zero data retention (ZDR).** A data-handling status for which Claude's PDF support is eligible. Restrictions apply to Covered Models, a designated group of models.

**HIPAA eligibility.** A second status that PDF support holds. It extends to PDFs sent inline through the Messages API and excludes PDFs sent through the Files API.

**Files API.** The service for uploading a PDF and referring to it later by `file_id`, the alternative to embedding its bytes.

**`/v1/messages`.** The endpoint to which the ZDR and HIPAA eligibility of PDF support applies, subject to the two limits above.